A disabled Claude OpenTelemetry destination, an OTLP endpoint configured to receive spans from the Claude API, loses the spans produced while it is off. The API drops them for that destination. Clicking **Enable** in the Claude Console restarts export within about a minute, but the API doesn't go back and send the spans from the disabled period.